The choice of model in MCP (Model Context Protocol) sampling belongs entirely to the client. A server that asks the client for LLM output with `sampling/createMessage` cannot dictate which model answers; it can only say what it would prefer, and the client MAY disregard that. The place for those wishes is the optional `modelPreferences` field in `CreateMessageRequestParams`. This holds in specification version 2026-07-28, which also deprecates the sampling feature under SEP-2577.